**Q: We're a small business development team about to try Claude. I figured we'd build the automations first and write up reference material later. Is that the right order?**

Anthropic business development rep John Albert recommends the reverse: build the knowledge base before the workflows. In his August 7, 2026 article on how Anthropic's business development team uses Claude, he describes that knowledge base as a single external-facing document collecting the questions your team answers repeatedly, along with your best answers to them. Nobody has to write it by hand, he notes. You can point Claude at your relevant product docs and team channels and have it build the first version.